**Pre-launch checklist for the browser toolset entry**

Run through this list before the first Messages API request that declares the browser use tool. The tool is a client toolset: a single `tools` entry of type `browser_toolset_20260801` that gives Claude a group of member tools, such as `navigate` and `screenshot`, which your application executes. Any item that fails makes the Claude API answer `invalid_request_error` before Claude runs.

**Model**
- [ ] The `model` supports the toolset. Supported models include `claude-opus-5-5`, `claude-sonnet-5`, `claude-haiku-5-5` and `claude-opus-4-8`.

**Identity**
- [ ] The entry has no `name`.
- [ ] It is the only browser toolset entry in the request.
- [ ] None of your other tools is called `browser`.
- [ ] `tool_choice`, if its type is `tool`, names neither `browser` nor a member.

**Options on the entry**
- [ ] `strict: true` is absent.
- [ ] `input_examples` is absent.
- [ ] `allowed_callers` lists no code execution caller.
- [ ] `defer_loading` does not appear at the entry's top level; its place is on individual members inside `configs`.

**The `configs` map**
- [ ] Every key is the name of a member.
- [ ] Every value holds only `enabled`, `defer_loading`, or both.
- [ ] All members that end up enabled share one `defer_loading` value.
- [ ] At least one member is still enabled.

**Headers**
- [ ] The request does not send the `fine-grained-tool-streaming-2025-05-14` beta header.

The smallest entry that passes the tool-related checks is this:

```json
{ "type": "browser_toolset_20260801" }
```

It provides the 27 default members.